**If I fix the wording in a draft from outreach-composer, it's supposed to remember that next time, right?**

Yes, that is what the skill calls for. In Anthropic's small-business plugin, outreach-composer tells Claude to ask what to change after presenting a sequence and to expect edits, since "the first pass is a proposal, not a delivery." Every edit is to be folded back into the voice profile, the saved description of how the owner writes, which is shared by every skill that writes in the owner's name. The stated reason is that a correction made once should not have to be made again. If you change a sign-off today, for instance, that change belongs in the profile for later runs.